Logging only that a request was declined leaves out information that the Claude API supplies: a category for the refusal and an explanation of it. Both arrive in structured form on responses whose stop reason is `"refusal"`. With the Anthropic C# SDK, this block writes them to the console:

```csharp
if (response.StopReason == "refusal" && response.StopDetails is { } details)
{
    Console.WriteLine($"Category: {details.Category?.Raw()}");
    Console.WriteLine($"Explanation: {details.Explanation}");
}
```

The object that holds the two values is `response.StopDetails`.